**I saved the `id` from the very first response and pass it as `previous_message_id` on every turn. Turn two worked, turn three gives `thread_already_continued`. Isn't that the thread's ID?**

That `id` belongs to one response, not to the whole thread. In message threads (Claude Messages API beta, header `message-threads-2026-08-12`), each response `id` can be continued once, and reusing it returns the 400 you saw. Update the value after every turn so it points at the latest response:

```json
"thread": {"type": "continue", "previous_message_id": "<latest response id>"}
```

Sometimes that latest response never reaches your code, so you have no `id` to use. In that case, replay the full conversation from your own copy in a new request with `"thread": {"type": "create"}`.